Restarting Claude Code doesn't end your ability to continue a subagent's work: resume the same session, and the subagent can be resumed from there. Compaction of the main conversation doesn't alter the subagent's record either. Both behaviors come from subagent transcripts, which Claude Code writes to their own files and which persist within their session.